**Set the key once in the shell, then build the client empty**

To avoid typing a MongoDB Atlas model API key into each Voyage AI script, export it in the terminal:

```bash
export VOYAGE_API_KEY="<your model API key>"
```

Python code that uses the `voyageai` package can then construct its client with empty parentheses, and the key is found automatically:

```python
import voyageai

vo = voyageai.Client()
```

Supplying the key in code is the alternative, written as `voyageai.Client(api_key="<your model API key>")`. The environment variable behind the no-argument form is named `VOYAGE_API_KEY`.